The `claude_chat_sync_source_updated` activity in the Claude Compliance API feed (`GET /v1/compliance/activities`) records an update to the configuration of a Claude chat sync source, a connection that syncs external content into chats. Its `config_changed` field is an optional boolean that can also be null. The field says whether the update changed the stored sync-source configuration, and sync settings such as path filters count as part of that configuration. For a re-sync or a metadata-only refresh of the same resource, `config_changed` is false.